**Got a working curl for changing when a Managed Agents deployment runs?**

This request to the Claude API's beta Update Deployment endpoint replaces the deployment's cron schedule and leaves every other field as it was:

```bash
curl https://api.anthropic.com/v1/deployments/$DEPLOYMENT_ID \
    -H 'Content-Type: application/json' \
    -H 'anthropic-version: 2026-10-21' \
    -H 'anthropic-beta: managed-agents-2026-04-01' \
    -H "Authorization: Bearer $ANTHROPIC_API_KEY" \
    -d '{
          "schedule": {
            "expression": "0 9 * * 1-5",
            "timezone": "America/Los_Angeles",
            "type": "cron"
          }
        }'
```

The `schedule` object carries the cron `expression`, a `timezone` and the `type` value `cron`. The response is the updated deployment. In the example 200 response, its `schedule` repeats those three fields and adds `last_run_at`, a timestamp, and `upcoming_runs_at`, an array of timestamps.